A handful of stubborn tickets survive each sprint at a company making escape-room booking software, and the developer proposes moving the whole Claude Opus 5.5 coding agent one step above `high`. That step is `xhigh` effort, effort being the per-request setting that trades cost for intelligence.

On Anthropic's SWE-bench Pro subset, Claude Opus 5.5 at `xhigh` scored about 1.4 points above `high` and cost 2.5 times as much. The evidence behind the two settings is uneven: `xhigh` was run once, while `low`, `medium` and `high` each average two runs, all made on September 19 to 20, 2026. A 16,384-token cap per turn also cut off 2 `xhigh` attempts.

Before changing the setting for every request, the developer should run a sample of real tickets at both levels and decide whether a gain of that size justifies the multiple.